**Claude Opus 5, Go. Want top effort but zero thinking. Possible?**

Not above `high`. Claude Opus 5 lets you turn thinking off through the Anthropic Go SDK's disabled variant:

```go
anthropic.ThinkingConfigParamUnion{OfDisabled: &anthropic.ThinkingConfigDisabledParam{}}
```

It accepts that value only while `Effort` (set under `OutputConfig`) is `high` or lower. Pair it with `xhigh` or `max` and the Claude API returns a 400. Your choices on Claude Opus 5 are thinking off with effort at `high` or below, or effort at `xhigh`/`max` with thinking left on. Leaving `Thinking` unset keeps it on, because this model runs adaptive thinking by default. The option disappears on Claude Opus 5.5, Claude Opus 5.6 and Claude Sonnet 5.6, which reject `OfDisabled` at every effort.